**What Get Bundle Repositories leaves out**

Get Bundle Repositories, in the beta Claude Tag API for Claude Enterprise organizations, omits four kinds of access that a Bundle can hold:

* Access to a personal account's repositories, which can be write access.
* Access through a GitHub Enterprise host that uses a port other than 443 or is set up twice, which can also be write access.
* Access to a disconnected GitHub organization, which can work and be listed again if the connection returns.
* Access to a repository the GitHub App stopped reaching, which can work and be listed again if the repository returns.